# How to move from `disableDeploymentModeChooser` to `deploymentMode` in Claude Desktop

In Claude Desktop on third-party (3P) deployments, `disableDeploymentModeChooser` is a boolean (default false, since version 1.3834.0) named "Disable Claude.ai sign-in". It hides the Claude.ai option, so the login screen shows only the configured provider. It is not available in the Admin Console. The newer key `deploymentMode` replaces it.

1. **Find out where the old key is set.** In an MDM profile it keeps that profile in charge of the device. A value that only the bootstrap server sends (the server that can return configuration keys) does not have this effect.

2. **Translate the value.** Where the old key was `true`, set the new key to `3p`, and make sure that the configuration names a connection:

   ```json
   { "deploymentMode": "3p" }
   ```

3. **Put the new key in the MDM profile.** A bootstrap server can change `disableDeploymentModeChooser`, but it cannot change `deploymentMode`.

4. **Check app versions before removing the old key.** Versions before 4.16336.0 do not read `deploymentMode`. Where both keys are read, `3p` or `1p` wins over the old one.

5. **Know what a profile with neither setting allows.** A user can then sign in to Claude.ai with an organization that configures Claude Desktop in the Admin Console. The device mostly follows that organization's configuration from then on, including at later launches. `forceLoginOrgUUID` in the profile limits such a move to the organizations that it lists.

**Warning:** either `disableDeploymentModeChooser`, or `deploymentMode` set to `3p` or `1p`, turns an MDM profile into the device's whole configuration. This holds even for a profile that otherwise contains only app-behavior keys such as `disableAutoUpdates`.